The engineering lead at a recruiting platform needs to stop all of the company's agents from searching the web for a few days. She does not want to edit each agent, and she worries about killing long résumé-formatting jobs midway. The organization's web search and web fetch settings, on the Console's **Capabilities** page at `https://platform.claude.com/settings/capabilities`, fit this need, because they also apply in Claude Managed Agents sessions.

When an admin turns one of these tools off there, sessions are not stopped. Calls to the disabled tool, `web_search` in this case, return an error result to the agent, and the session continues. Her team should therefore expect error results on search calls while the setting is off, and should not read a still-running session as a sign that searching is still available.